**Business services in the PagerDuty REST API**

PagerDuty business services are business-level services that act as stakeholder-facing groupings. According to the pagerduty-api skill in Anthropic's claude-tag-plugins repository, they are listed and created at one path and managed individually at another. A third call returns their current impact state, and a fourth lists the configured status dashboards.

```
GET/POST /business_services
GET/PUT/DELETE /business_services/{id}
GET /business_services/impacts
GET /status_dashboards
```